**Auto-discovery in the minimal Claude Code plugin**

Auto-discovery is the mechanism by which Claude Code finds a plugin's command automatically when it is placed as a markdown file in the plugin's `commands/` directory. The minimal plugin example in the plugin-structure skill, part of Anthropic's plugin-dev plugin, relies on it: the `hello-world` sample puts `hello.md` in `commands/`, and Claude Code picks it up. The same example also has no dependencies, which it defines as no scripts, hooks or external resources.